Coaches at a fitness studio each have a session open with an agent that edits class rosters. The studio's developer updated the agent at noon to require approval for every call and confirmed the setting by reading it back. At one o'clock, a session opened that morning moved a member to another class with no prompt.

That is how Claude Managed Agents on Amazon Bedrock, currently in beta, treats a permission policy update: it doesn't reach existing sessions. A session begun before the switch to `{"type": "always_ask"}` carries on without it.

Enforcing the new policy means archiving each existing session of the agent and starting a new one. The same goes for sessions of any coordinator, an agent that delegates to others, whose list includes the roster agent. That coordinator must first be updated to name the roster agent's new version, or its new sessions miss the change too.